"What If the Detective Built This," a Claude marketplace plugin credited to Lex, reconstructs the evidence chain behind a result. According to its listing, the raw material for that reconstruction is the user's own records. The rebuilt chain is one component of the plain-verdict review that the plugin gives when a user asks for the Detective to take a look.